An engineer who has just been voted in as the secondary release manager for the Model Context Protocol (MCP) project asks his team lead for time off other work for "just this one release". That request is too small. In MCP, the secondary release manager moves up to become the primary release manager for the release that follows, so he is committing to two cycles: one assisting and one leading.

He will not face the second cycle alone. Core Maintainers, who provide project-wide technical leadership, select a new secondary release manager before planning for that next release begins. The rotation has one exception, at its start: the primary release managers for the first release do not need to have served as secondary release managers beforehand.